# How to leave thinking blocks out of a Claude API conversation history

A client that replays `thinking` blocks to the Claude API does not have to send every one. The preserved-thinking check, which validates replayed blocks against what came before them, permits omissions in specific shapes.

1. **Choose an allowed cut.** Remove blocks from the start of the history, oldest first; remove them from the end; or remove all of them. Whatever remains has to be an unbroken run of the original sequence. The price is the removed reasoning, while the blocks you keep stay valid.

2. **Treat adjacent blocks as a unit.** When a turn holds several thinking blocks with no other block between them, the API checks them together. Drop the whole group or keep the whole group. The `prefix_diff.py` script does not test for this, so verify it in your trimming code.

3. **Protect an unfinished tool call.** If an assistant turn has a `tool_use` whose `tool_result` has not arrived yet, leave that turn's thinking in place.

4. **Do not cut from the middle.** Taking out a block that has kept blocks on both sides invalidates every thinking block after the gap.

5. **Make the removal permanent.** Restoring a block that was dropped earlier invalidates the blocks generated during its absence. Record each removal in the stored conversation, so that a later request rebuilt from storage cannot bring the block back.

With five thinking blocks T1 to T5, each in its own completed turn, sending T3, T4, T5 is a cut from the start, and sending T1, T2, T3 is a cut from the end. Both are allowed. Sending T1, T2, T4, T5 breaks the run and invalidates T4 and T5.